A brewery's tour assistant preloads its tasting notes at startup, yet the first real guest still gets no cache read. The preload is a Claude Messages API pre-warm, a `max_tokens: 0` request that writes the prompt cache without producing a reply, and two mistakes can leave its entry useless.

The first is marking the placeholder user message with `cache_control`. The entry is then keyed to that placeholder, so a guest's actual question will not hit it. The breakpoint belongs on the last block that both requests share, usually the system prompt or tool definitions.

The second is a settings mismatch. The thinking configuration and `output_config.effort` are rendered into the prompt, so a pre-warm with different values can write an entry that real traffic never hits. Both should match the follow-up requests. One limit applies: a `max_tokens: 0` request with `thinking.type: "enabled"` is rejected with `invalid_request_error`.